A week after her first email went unanswered, an independent recruiting consultant is about to send a second one that begins, "Just following up on my previous email." She suspects it gives the reader no reason to reply.

That line opens the generic draft in the follow-up email example of before-after-examples.md, a reference file in Tribe AI's Brand Voice plugin for Claude Cowork. The example applies the principle "Add new value each touch," which means no empty follow-ups. In the rewrite, written for a fictional B2B SaaS company, the sender announces a newly published Q4 benchmark report on enterprise sales velocity and lists three insights relevant to the recipient's company. The annotation marks this as Data-driven because benchmark data replaces a bare "following up." To follow the pattern, the consultant would bring new material of her own to the second message.